Sensitivity label blocking in Claude for Outlook, an Enterprise plan feature for members signed in with a Claude organization account, keeps Claude from reading email that has a Microsoft Purview label the organization blocks. Quoted text is an exception. When a reply, forward, or draft quotes another message, the quoted text is not covered unless that reply, forward, or draft has a blocked label itself. A blocked label on the original message does not protect the quoted copy.